**Q: If I set `isClaudeCodeForDesktopEnabled` to `false` in our third-party Claude Desktop deployment, what exactly stops working, and what will users see?**

Claude Desktop v1.44121.1, released on 2026-09-02, changed this key's behavior for third-party (3P) deployments. With the value `false`, three things stopped:

- The app no longer started Code sessions, even if asked directly.
- Preview no longer scanned projects for a dev server.
- The computer was no longer offered for Remote Control.

A user who requests a Code session anyway sees the message "Code sessions are turned off by your organization". That message replaced the retry prompt that appeared in this situation before v1.44121.1.